`GET /v1/environments/{environment_id}/work/stats` is the call to make when a Claude Managed Agents (beta) session on a self-hosted environment stays queued. Such a session waits instead of failing, because no worker is claiming work. Inspect `workers_polling` and `depth` (C# and Go: `WorkersPolling` and `Depth`). In the Python SDK, run from outside the worker host:

```python
import os

import anthropic

client = anthropic.Anthropic()

stats = client.beta.environments.work.stats(os.environ["ANTHROPIC_ENVIRONMENT_ID"])
print(f"depth={stats.depth} workers_polling={stats.workers_polling}")
```